**Q: Is `high` still what I get if I leave effort out? I'm porting a Claude Sonnet 5.5 service to Claude Opus 5.6.**

No. Claude Opus 5.6 defaults to `medium` effort. Claude Sonnet 5.5 defaults to `high`, as do Claude Sonnet 5 and Claude Opus 5, 4.8, 4.7, 4.6 and 4.5. A Messages API request without an effort setting therefore runs one level lower after the move, even though it succeeds. To stay where you were, set `output_config.effort` to `high`:

```json
{
  "model": "claude-opus-5-6",
  "max_tokens": 4096,
  "output_config": { "effort": "high" },
  "messages": [{ "role": "user", "content": "..." }]
}
```

The Java and PHP SDKs spell the field `outputConfig.effort`, and the C# and Go SDKs spell it `OutputConfig.Effort`. You can also test several levels on your workload before choosing one.